**Some beta `Type` fields kept their enum and others lost it. Is that a bug?**

*I'm on Go SDK v2 and it looks half-finished to me. My C# colleagues see the same split.*

The split is intended, and it follows whether the field is required. In the SDKs for Claude API version `2026-10-21`, a field loses its single-member enum only when it is required and can hold just one value. An optional field keeps its enum. `BetaManagedAgentsBashToolConfigParams.Type` in Go SDK v2 is optional, so its enum stays, and the same goes for `BetaManagedAgentsGlobToolConfigParams.Type` in C# SDK v13. When you clean up enum references during the migration, check whether the field is required before treating its enum as removed.